**Granting key access for the `eu` region**

For a platform's Cloud KMS key to serve the `eu` region of Enterprise Frontier Safeguards (EFS, beta) on Google Cloud, two roles go to the account whose address contains `ar-eu`:

```bash
gcloud kms keys add-iam-policy-binding KEY \
  --project=KEY_PROJECT_ID --keyring=KEY_RING --location=LOCATION \
  --member=serviceAccount:cmek-service@pinnacle-antfort-ar-eu.iam.gserviceaccount.com \
  --role=roles/cloudkms.cryptoKeyEncrypterDecrypter

gcloud kms keys add-iam-policy-binding KEY \
  --project=KEY_PROJECT_ID --keyring=KEY_RING --location=LOCATION \
  --member=serviceAccount:cmek-service@pinnacle-antfort-ar-eu.iam.gserviceaccount.com \
  --role=roles/cloudkms.viewer
```

That member is the EFS key service. Its address differs per region, so a key that also serves `us` or `global` needs the same pair of commands with `ar-us` or `ar-global`.